The minimum cacheable prompt length is a threshold that a conversation must meet before prompt caching in the Claude Messages API takes effect. Setting `cache_control` is necessary but not sufficient. In a brief exchange, such as three short turns followed by a mid-conversation system message (a `"role": "system"` entry in `messages`), the prompt falls below the threshold. Both `cache_creation_input_tokens` and `cache_read_input_tokens` then remain at 0 until the conversation grows long enough.